**How to review and file a cease-and-desist triage memo as a lawyer**

These steps are for a lawyer or legal professional who has run `/ip-legal:cease-desist --receive`, from Anthropic's claude-for-legal ip-legal plugin, on an incoming cease-and-desist letter.

1. **Read the analysis in order.** The memo, titled "C&D Received — Triage," covers the assertion, rights validity, the legal basis cited, a plausibility assessment and "our exposure" before it reaches options, deadlines and immediate actions.

2. **Check every citation independently.** Each authority in the legal basis carries the tag `[SME VERIFY: applicability / currency / jurisdiction]`, where SME means subject-matter expert. A second tag gives its origin: Westlaw, user provided, model knowledge — verify, or web search — verify. None is to be relied on until checked.

3. **Confirm the recommendation.** Options A to F are comply quickly, negotiate, respond firmly, ignore and preserve, pre-empt with a declaratory judgment action, and file to cancel or invalidate. The memo picks one, gives two sentences of reasons and tags it `[SME VERIFY: counsel to confirm before executing]`.

4. **Review the three kinds of deadline.** They are the sender's stated date, your side's internal decision deadline and the legal deadlines. The last group includes the statute of limitations on any underlying claim, contractual cure periods and forum-specific timelines.

5. **Work through the immediate actions.** The checklist asks whether a legal hold was issued, whether the matter was created in the log, which counsel is assigned, whether insurance was tendered, and who handles internal escalation and when.

6. **Handle the memo as privileged.** For your role, the skill marks it attorney-client and/or work-product material. Do not forward it or share it with the counterparty, and scrub it before attaching it to an insurance tender. Store it with privileged matter material and mark it per house privilege conventions.